When a shopper asks where an order is or how returns work, the answer comes from the store's own order and policy systems. Order status appears as a UI component within the chat, as do the cart, plans, comparisons, and products. If the shopper asks for something to be remembered, it carries over to later sessions. The agent behaving this way is the shopping agent of Claude for commerce, an open-source blueprint for commerce agents on Claude.